# Lab exercise: print Claude's progress updates with the Python SDK

**Objective.** Turn on progress updates, the short notes that Claude writes between tool calls for a human observer, and see how the prompt affects them. The feature is in beta on select models, and this lab uses Claude Opus 5.5 on the Messages API.

**Starter code.** Define `tools` and a `messages` list that ends in a tool result, then run:

```python
import anthropic

client = anthropic.Anthropic()

response = client.beta.messages.create(
    model="claude-opus-5-5",
    max_tokens=16000,
    thinking={"type": "adaptive", "display": "updates"},
    betas=["thinking-display-updates-2026-08-18"],
    system="Give a short update before the first tool call and at the end.",
    tools=tools,
    messages=messages,
)

for block in response.content:
    if block.type == "thinking" and block.thinking:
        print(f"Update: {block.thinking}")
    elif block.type == "text":
        print(block.text)
```

**Task 1: find the two switches.** They are the `display` value `"updates"` and the beta `thinking-display-updates-2026-08-18`, which every request must send.

**Task 2: change the system prompt.** Name different moments for an update and compare runs. The system prompt is where to state when you want updates. Expect Claude Opus 5.5 to write fewer of them at higher effort and during long chains of tool calls. It can also skip an update or put a short remark in a text block, which is why the loop prints both types.

**Task 3: delete the `Update` branch and predict the bill.** Hiding updates saves nothing. They count as output tokens at their full length whether or not they are displayed, and the printed text is only a summary, so its size is not what you pay for.

**Task 4: plan for early stops.** Decide what your app shows when a response is cut off, since its final block can be a progress update that says so.